# How to build a human-approval client for Claude Managed Agents in Python

Some tool calls in a Claude Managed Agents session wait for a person. An `agent.tool_use` or `agent.mcp_tool_use` event whose `evaluated_permission` is `ask` stays pending until the client sends `user.tool_confirmation`. An `agent.custom_tool_use` likewise waits for `user.custom_tool_result`.

**1. Receive events through the SDK.** Use `sessions.events.stream()` and `sessions.events.list()`, which are preferred over HTTP code written by hand.

**2. Expect drops during the wait.** The server-sent events stream offers no replay. If it breaks while a call is pending, the client disconnects, the session idles, and a plain reconnect leads to no resolution, which is a deadlock. Merge the reopened stream with the event list by event ID so that the pending call is seen again.

**3. Hold chat input while approval is open.** Ordinarily a user can send several messages without waiting for a reply: a `running` or `idle` session queues them and handles them in order. At `stop_reason: requires_action`, only settle events (those resolving what is pending) are accepted, and a `user.message` returns a 400 unless the session has async tools.

**4. Handle the budget pause separately.** A session at `budget_reached` also takes only settle events. It resumes when its budget is changed or removed.

**5. Enforce any approval deadline yourself.** When polling over raw HTTP, do not count on `httpx.Timeout(n)` or the `requests` argument `timeout=(c, r)`. Both are read timeouts per chunk that restart with every byte, so a slow trickle can block indefinitely. Compare `time.monotonic()` with a deadline in the loop and bail out explicitly.